To read a prospective client's whole pile of account files at once, and still have every result back before the turn ends, Claude issues one subagent call per file in one response and keeps each call in the foreground with `run_in_background: false`. The call is `Agent(claude-for-financial-advisors:statement-extract)`. This instruction comes from Step 2 (Clean the Files) of the prospect-intake skill in Claude for Financial Advisors, a plugin from Anthropic that gives advisors ready-to-run workflows for Claude Cowork.